Seeing Claude spend organized by an organization's existing codes starts with labeling the work: projects, chats, and sessions can each be tagged with those codes, and most of their spend then becomes visible by tag. The Claude changelog calls this feature Project tags and reports that it has reached general availability for Claude Enterprise organizations that are eligible.